Fetching a Zoom Room location's profile, updating it and deleting the location all go through one Zoom Rooms API path keyed by the location's ID, relative to `https://api.zoom.us/v2`:

```
GET    /rooms/locations/{locationId}
PATCH  /rooms/locations/{locationId}
DELETE /rooms/locations/{locationId}
```

In the order shown, the Zoom plugin for Claude names these operations in its `rooms.md` inventory as `getZRLocationProfile` for the read, `updateZRLocationProfile` for the profile update and `deleteAZRLocation` for the deletion.